A data analyst has inherited a set of charts in Grafana Cloud from a colleague who left. He wants to learn what queries sit behind each panel, organize things into a folder, and mark the day of a release.

The Grafana Cloud plugin for Claude lists tools on both subjects. For dashboards they include `get_dashboard_by_uid`, `get_dashboard_panel_queries`, `get_dashboard_property`, `get_dashboard_summary`, and `create_folder`. For annotations, the notes used to mark events, it lists `create_annotation`, `get_annotations`, and `get_annotation_tags`.

Judged by name, `get_dashboard_summary` suits a first look at an unfamiliar dashboard, and `get_dashboard_panel_queries` addresses his question about the queries. `create_folder` makes the folder, `create_annotation` marks the release, and `get_annotations` fetches existing annotations. The plugin requires a Grafana Cloud account and the Assistant Cloud MCP User role, held by default at Editor or higher.